**New Pro subscriber here. A coworker told me Claude has a mode that digs into a question with lots of searches. Where do I switch it on?**

That feature is called Research. In the chat interface, click the "+" button on the bottom left, then click "Research." A blue indicator appears at the bottom of the chat window, which tells you Research is on. From there you can ask Claude your question. Check that web search is turned on too, since Research doesn't function without it. Your Pro plan qualifies, as do Max, Team, and Enterprise, and the feature works on the web, in Claude Desktop, and in Claude Mobile.